Starting a new Teams chat through Claude's Microsoft 365 connector needs the `Chat.Create` permission, used by `teams_create_chat`. Writing into a chat that already exists is a different action with a different permission, `ChatMessage.Send`, used by `teams_send_chat_message`. Channel messaging falls under `ChannelMessage.Send`, which covers posting or replying in a channel with `teams_send_channel_message` and replying in a channel thread with `teams_reply_channel_message`. Together these four make up the connector's Teams write tools for work or school accounts.